Nadia opens a Claude Code cloud session and finds that the mods she installed aren't doing anything yet. The debug log shows her mod's name, `not loaded:`, and then:

```text
hooks modules a person installed wait for the rollout switch in this process
```

She's about to reinstall everything, but the message doesn't call for that. In a cloud session, this refusal means her mods are waiting to load, and the remedy is to send another message in the same session.

Two signs change the advice. If the line includes `could not be read`, or if she sees `Mods you installed aren't running in this session`, she should start a new session instead of sending another message. Nadia reads the full line to its end, finds neither sign, and sends her next message.